tl;dv is a small software company based in Europe whose platform specializes in meeting intelligence, meaning it turns recorded meetings into summaries, analysis and recommendations. The company is a customer of the Claude Platform and is the subject of a Claude customer case study titled "tl;dv boosts revenue 500% from AI-powered meeting intelligence with Claude." That case study lists tl;dv's industry as software, its size as small and its location as Europe.